# Recipe: make the opened URL match the checked URL (Python)

**Problem.** Claude may call `navigate` with a bare host such as `example.com`. The browser toolset (beta, Anthropic Python SDK) hands that string unchanged to your URL policy and then to your driver, without adding a scheme. If the two complete it differently, the browser opens something that was never checked.

**Solution.** Use one scheme test in both places.

```python
import re
from urllib.parse import urlsplit

ALLOWED_HOSTS = ("example.com", "iana.org")
SCHEME_PREFIX = re.compile(r"[a-z][a-z0-9+.-]*:", re.IGNORECASE)


def add_scheme(url: str) -> str:
    return url if SCHEME_PREFIX.match(url) else f"https://{url}"


def is_allowed(url: str) -> bool:
    if url.lower() == "about:blank":
        return True
    try:
        parts = urlsplit(add_scheme(url).replace("\\", "/"))
    except ValueError:
        return False
    host = parts.hostname or ""
    listed = any(host == name or host.endswith(f".{name}") for name in ALLOWED_HOSTS)
    return parts.scheme in ("http", "https") and listed
```

Your `url_policy` function calls `is_allowed` and raises `ToolError` on `False`. Your driver's `navigate` calls `add_scheme` on `input.url` before opening it, except for the values `"back"`, `"forward"`, and `"reload"`, which aren't URLs.

**What passes.** The function returns `True` for `about:blank`. Any other URL needs an `http` or `https` scheme and a host that equals a listed name or ends in a dot plus that name, so subdomains pass.

**Why the scheme test on the last line matters.** The SDK checks no schemes, so refusing them falls to your code. A `javascript:` URL would run script in the current page even with `javascript_exec` off. A `file:` URL would expose files on the browser host to Claude. Container egress rules stop neither. Allowing only `http` and `https` also shuts out `view-source:` and `data:`.

**Caution.** This check is an example and isn't production grade.